**Worked example: from a server URL to a working chat in Claude**

Priya is on the Claude Pro plan, has eleven connectors active, and wants Claude to work with a remote MCP server that isn't in the Connectors Directory. That calls for a custom connector. Her plan qualifies: custom connectors using remote MCP work on Claude, Cowork and Claude Desktop for Free, Pro, Max, Ultra, Team and Enterprise users, and Free users are capped at one. Since a custom connector can reach a service that Anthropic hasn't verified, she first confirms that she trusts the organization running the server, and she reviews the authentication permissions carefully.

On Claude Desktop she clicks "Add," hovers over "Custom" and picks "Web." She enters the name that will show in the connectors list and then the server's URL. Claude detects authentication settings, which she reviews before setting the authentication options and clicking "Add." She finishes with the connection process used for directory connectors.

In a new chat she types "/" (the "+" button at the lower left opens the same menu), hovers over "Connectors," and toggles on the new connector and Linear for this conversation. When she writes "Create a new issue for the login bug," Claude uses Linear to create it in her workspace.

Because she has 10 or more connectors active, she reconsiders how they load. Under "Connectors," then "Tool access," she moves from the default, Auto, which suits most users, to On demand to give the conversation more room. Linear and other connected services are available the next time she logs in on Claude for iOS.